Step 1 of the `estate-and-tax-brief` skill, part of Anthropic's Claude for Financial Advisors plugin, is titled "Since We Last Met — CRM Context." It tells Claude to query the household's CRM (the advisor's client relationship system, such as Wealthbox, Redtail or Salesforce) for the most recent meeting notes and for open action items tied to the estate plan: trust funding, titling and beneficiary designations. The resulting recap opens the brief, letting the advisor see what has or hasn't changed before reaching the current comparison of plan and accounts.